Software with no API can still be handled by Claude, which can click through it on the person's own machine. The same ability covers opening other native applications and operating them, for instance to edit a PowerPoint or complete a form in a desktop tool. Claude Chat does not offer this. The mode that does is Claude Cowork, on the condition that computer use is enabled.